**Is there any way to get Claude to answer from Taiwanese news coverage and show me which article it came from?**

Yes. The Claude marketplace lists a connector called 中央社新聞 CNA TAIWAN NEWS, found at claude.com/marketplace/plugins/cna-mcp. Once added, it gives Claude direct access to the proprietary database of Taiwan's CNA (中央社), and the answers it produces can be followed back to the original news articles. The listing sums this up with the tagline "Taiwan CNA news, sourced answers." There is one condition: the connector requires an active account, and the Chinese description says you must register for a subscription plan before using it.